A gateway team at a furniture retailer routes every Claude API call through an internal proxy, and the proxy strips any beta header that isn't on an approved list. The chat team wants to look into its prompt cache behavior and assumes it must first get a new header approved.

That step is unnecessary. On September 23, 2026, cache diagnostics left beta on the Claude API, and the `cache-diagnosis-2026-04-07` beta header stopped being required. The opt-in sits in the request body: include the `diagnostics` object on the Messages request. On the first turn of a conversation it looks like this:

```json
"diagnostics": {"previous_message_id": null}
```

Because nothing depends on the header, the proxy's list can stay as it is. If another service at the retailer still sends `cache-diagnosis-2026-04-07`, it needs no urgent fix, since requests carrying the header kept working as before.